**`result_index` and `local_command` on result messages**

`result_index` and `local_command` are two result-message fields that version 0.3.268 of the TypeScript Claude Agent SDK added. `result_index` gives the result's position in delivery order within the run, with counting starting at 0. `local_command` appears on the result of a turn that ran a slash command without entering the model loop, and it carries the name of that command.